A QA analyst on Linux hides all build folders from a summarising script but wants it to read the test reports kept in one subfolder:

```json
{
  "filesystem": {
    "denyRead": ["**/build/**"],
    "allowRead": ["build/reports"]
  }
}
```

The script still cannot read the reports that were already there. Anthropic Sandbox Runtime (srt) covers the denied directory with a tmpfs mount, a temporary file system, and binds an `allowRead` path beneath it back over that mount. However, each entry beneath the allowed path that the deny pattern matches keeps its own mask. Under a `/**` pattern that is every entry there, so only what is created beneath `build/reports` later is readable.

A related rule concerns location: srt binds an `allowRead` or `allowWrite` path back over a denied directory only where it really is, so no directory shows under a second name inside the sandbox.